**Counting the billed requests behind one answer**

Imagine a turn made of an opening request, two resuming requests, and one retry after a failure. Whichever of those the Claude API serves, it bills, with no exemption for the retry. The retry carries a further side effect, since server tools can run again. A per-turn budget keeps this in check, and it is the recommended safeguard when sending tokens back with Resumable Messages, the beta feature enabled by the `resumption-2026-10-08` header.